# Reviewer Comments on a Catch-All Handler in Anthropic Python SDK Code

A pull request wraps a Claude API call like this:

```python
try:
    response = client.messages.create(...)
except Exception:
    print("Something went wrong")
```

**Comment 1: the message hides the cause.** The SDK raises a typed exception for each kind of failure. `anthropic.AuthenticationError` signals an invalid API key, while `anthropic.PermissionDeniedError` signals a key without the required permissions. `anthropic.NotFoundError` points to an invalid model or endpoint. `anthropic.BadRequestError` explains the problem in `e.message`. Rate limits raise `anthropic.RateLimitError`, general status errors raise `anthropic.APIStatusError`, and network trouble raises `anthropic.APIConnectionError`.

**Comment 2: rate limits can carry a wait time.** Read the number of seconds from the response's `retry-after` header, and default to 60 if it is missing.

**Comment 3: follow the standard order.** Put the specific handlers at the top and `APIStatusError` below them, where a `status_code` of 500 or more is treated as a server error to retry later. Finish with the connection handler.

Suggested replacement:

```python
try:
    response = client.messages.create(...)
except anthropic.BadRequestError as e:
    print(f"Bad request: {e.message}")
except anthropic.AuthenticationError:
    print("Invalid API key")
except anthropic.PermissionDeniedError:
    print("Key lacks permissions")
except anthropic.NotFoundError:
    print("Check the model or endpoint")
except anthropic.RateLimitError as e:
    retry_after = int(e.response.headers.get("retry-after", "60"))
    print(f"Retry after {retry_after}s")
except anthropic.APIStatusError as e:
    if e.status_code >= 500:
        print(f"Server error {e.status_code}, retry later")
    else:
        print(f"API error: {e.message}")
except anthropic.APIConnectionError:
    print("Check the network")
```